The Zoom Phone Billing Account group in the granular OAuth scopes reference of the Zoom plugin for Claude (anthropics/knowledge-work-plugins) contains two endpoints, and both are read-only. Each has an `:admin` scope and a `:master` scope:

```
Get billing account details   phone:read:billing_account:admin
Get billing account details   phone:read:billing_account:master
List billing accounts         phone:read:list_billing_accounts:admin
List billing accounts         phone:read:list_billing_accounts:master
```

The group lists no write, update or delete scope.